`injection_location: {"header": true}` is the narrower configuration for a Claude Managed Agents `environment_variable` vault credential. The field selects the request parts in which the real secret replaces the sandbox's placeholder, and a header suits most services because they read an API key from a request header. The body is the broader exposure surface, since request bodies are often assembled from content the agent is working with.

```json
"injection_location": { "header": true }
```